**The result message of a streamed turn**

The result message is the last SDK message that the hosted Python Claude Agent SDK server in the "Hosting your agent" cookbook streams for a turn. Its fields include `subtype`, `duration_ms`, `duration_api_ms`, `is_error`, `num_turns`, `session_id`, `stop_reason`, `total_cost_usd` and `usage`. This sample comes from a turn on `claude-sonnet-4-6`, with the contents of `usage` cut:

```text
event: message
data: {"subtype": "success", "duration_ms": 20980, "duration_api_ms": 20812, "is_error": false, "num_turns": 3, "session_id": "77597263-a169-4236-b3d4-8ec14f90fd2b", "stop_reason": "end_turn", "total_cost_usd": 0.0502906, "usage": {...}}
```